The GitLab plugin for Claude Code supports two kinds of GitLab deployment: GitLab.com and self-managed GitLab instances. Its Claude plugin marketplace listing states that it works with both. A user whose projects sit on either type of GitLab can therefore connect Claude Code to their instance and work with its repositories, merge requests and pipelines.